# Tool descriptions visible, conversation absent

A new Claude API OpenTelemetry trace may show a tool's name and description, an MCP server's name, token counts, status, timing, and identifiers, yet contain none of the conversation. That result is expected when nobody has changed the content mode, the setting that decides whether prompts and responses are exported. Text you chose yourself, including agent names and descriptions, still appears, while model prompts and responses do not. This default mode is Metadata only, spelled `metadata_only` in the Anthropic SDK.